A request to Claude Platform on AWS fails with a 403 `permission_error` naming the denied action when the caller lacks `sts:GetWebIdentityToken` or `sts:TagGetWebIdentityToken`, even if its `aws-external-anthropic` actions are allowed. Custom IAM policies must include statements like these:

```json
[
  {
    "Effect": "Allow",
    "Action": ["aws-external-anthropic:ListWorkspaces", "sts:TagGetWebIdentityToken"],
    "Resource": "*"
  },
  {
    "Effect": "Allow",
    "Action": "sts:GetWebIdentityToken",
    "Resource": "*",
    "Condition": {
      "ForAnyValue:StringEquals": {
        "sts:IdentityTokenAudience": [
          "https://api.anthropic.com",
          "https://platform.claude.com"
        ]
      },
      "StringEquals": {
        "aws:CalledViaLast": "aws-external-anthropic.amazonaws.com"
      }
    }
  }
]
```

No such additions are needed for a principal holding one of three AWS managed policies that carry both actions: `AnthropicReadOnlyAccess`, `AnthropicLimitedAccess`, or `AnthropicFullAccess`.